An engineering manager hears two complaints. Senior developers are tired of approving each step Claude takes, while a junior developer turned approvals off and did not follow what changed. He wants one team decision applied in Claude Desktop on 3P (third-party).

Permission modes are managed with five keys in the Capabilities category:

- `autoModeEnabled`: Allow Auto mode
- `autoModeClassifierModel`: Auto mode classifier model
- `autoModeRules`: Auto mode rules
- `disableBypassPermissionsMode`: Disable bypass permissions mode
- `skipApprovalsEnabled`: Allow "Skip all approvals" mode

The wording runs in two directions: `disableBypassPermissionsMode` is phrased as disabling, while `autoModeEnabled` and `skipApprovalsEnabled` are phrased as allowing. Unless labeled otherwise, keys can be set in an MDM profile or the local configuration file, or returned from a bootstrap server. All five also work with Admin Console deployments.